**Q: Can Claude Code write the CLAUDE.md for me? Don't want to start from a blank file.**

It can. Open Claude Code in your project and run this command:

```text
/init
```

Claude then generates a CLAUDE.md for the project. That's the Markdown file in the project root which Claude Code reads automatically at the start of every session, giving it persistent memory about the codebase. Read through what Claude wrote and edit it, removing lines you wouldn't bother telling a new teammate. On timing, the Claude Code 101 course from Claude Academy suggests working without a CLAUDE.md at first and running `/init` once you've seen where Claude needs correcting.